Restaurant groups license a menu-planning assistant whose settings page lets each customer pick a Claude model. The vendor hosts it on Microsoft Foundry (hosted on Anthropic) and wants to mark the choices for which a refused request can be retried elsewhere without paying to cache the conversation twice.

That benefit is fallback credit, in beta on the Messages API with the `fallback-credit-2026-07-01` header. Ten models support it:

- Claude Fable 5.2, Claude Fable 5.1, Claude Fable 5
- Claude Mythos 5.2, Claude Mythos 5.1
- Claude Opus 5.6, Claude Opus 5.5, Claude Opus 5
- Claude Sonnet 5.6, Claude Sonnet 5.5

The whole set is available on Microsoft Foundry (hosted on Anthropic), on the Claude API, and on both the Anthropic managed and Google managed versions of Claude Models on Google Cloud. Other platforms have shorter lists, including Microsoft Foundry (hosted on Azure), so the labels can't be copied there unchanged.